**`compact-2026-09-04` at a glance**

`compact-2026-09-04` is the beta header for compaction with preserved thinking, in which thinking blocks in turns kept after an API-written summary can stay valid.

Supported models: `claude-fable-5-2`, `claude-fable-5-1`, `claude-mythos-5-2`, `claude-mythos-5-1`, `claude-opus-5-6`, `claude-opus-5-5`, `claude-sonnet-5-6`, `claude-sonnet-5-5` and `claude-haiku-5-5`.

Platforms, all with beta status: the Claude API, Amazon Bedrock, Claude Platform on AWS, Claude Models on Google Cloud (Google managed) and Microsoft Foundry.